So that Claude reads only what a task needs, one Claude marketplace plugin splits a .NET library's complete API reference into topics. Queries form one topic, field-level policies another, and errors and the reflection cache make up the other two that the listing names. This plugin is DynamicWhere.ex, and it documents the Entity Framework Core library of the same name.